Whose access does Claude use when a person asks it privately to work on a repository hosted on a registered GitHub Enterprise Server instance? It uses that person's own GitHub Enterprise account, not the repositories an admin granted through a bundle. Claude Tag applies this rule in one-to-one direct messages, whereas channels rely on bundle grants.